**"Be faster" made the wrong promise**

A developer at a geospatial analytics firm worries that telling a Claude Opus 5.6 coding agent to hurry will lead to skipped checks or careless cleanup. Anthropic's reminder for slow commands spells out what speed may and may not cost. Send it as a system message in the conversation after any command over 15 seconds, at most once per minute, and keep it in the history:

```text
One of your commands was slow. From now on, make slow commands finish sooner. Still run every test and check you normally would, just as often, including the slow ones. Split slow commands, such as test suites, into parts that don't depend on each other and run them at the same time in one tool call. When you write a script to check or measure something, make it finish in about a minute, unless you need a longer run to get a reliable answer. Don't save time in a way that could overload the computer, damage the user's project, or make the results less reliable. Before deleting something you didn't create, look at what it contains, and ask first if it holds anything the user didn't mention. Still ask for authorization when you normally would, and keep working if the user asked you to.
```

Time is saved through parallel parts and short measurement scripts. Test frequency, reliability, inspection before deletion and authorization requests all stay in place.